A commercial cleaning business owner is quoting a new office contract and does not know how many floors the tenant occupies. She asks whether Claude could just pick a reasonable figure and keep the proposal tidy.

The proposal-builder skill in Anthropic's Small Business plugin rules that out with a plain instruction: "Never guess silently." Its reasoning is that a number with an invisible assumption behind it is the mechanism by which a profitable job becomes a loss. The skill leaves Claude two options for the missing floor count. It can ask her, if the answer materially changes the price and she can get it quickly. If the job needs to move, it can write the assumption into the customer-visible text of the proposal, so the tenant sees what the price depends on.